**`value` types for `form_input`**

`form_input` sets a form element's value directly, and its `value` parameter may be a `string`, a `number` or a `boolean`. Checkboxes take a `boolean`. Selects take either an option's value or the text it visibly displays. The element is identified by `target: RefTarget`, a reference of the kind `read_page` and `find` attach to elements, so coordinates aren't accepted; `tab_id` is optional. The member is part of the Claude API's browser use tool, `browser_toolset_20260801`, and your application's executor applies the change in the browser it controls.